An organization with zero data retention, or one on a HIPAA-ready Enterprise plan, will not see file classification labels such as Confidential in its Compliance API responses. These are examples of the organizations that are left out, and there can be others. For a Claude Enterprise organization that does receive them, no setting has to be enabled first. The labels in question are Microsoft Purview sensitivity labels (MIP labels), which the Compliance API currently offers as a beta.